An open-source database project uses agents to triage bugs in sessions that work with its Git repository. Many volunteers have commit rights, which never seemed related to how the agents behave. The maintainer who hosts the agents is about to upgrade from 0.18.0.

In self-hosted Claude Managed Agents 0.20.0, commit rights matter. The release tells agents to follow the skills found in a repository's `.claude/skills` directory. Anyone able to commit a file there can influence what an agent is told to follow when a session uses that repository.

Before the maintenance window, the maintainer should list the Git repositories that sessions use and check who can commit to each. Looking at what `.claude/skills` currently contains in those repositories shows which skills agents will be told to follow once 0.20.0 is running.